**Q: Who double-checks the findings of the Claude Security plugin's early reachability audit before they land in the report?**

A separate "clean agent" validates them adversarially in step 7 of the audit, which is stage 2 of the attack-surface-analysis skill in the Claude Security plugin for Claude Code. Every finding goes to it: unintended-early items, state-ordering gaps, and boundary bookkeeping defects. The clean agent receives the claim and its coordinates, but never the auditor's trace or notes. Only confirmed findings enter the report and the counts, while refuted and unresolved items are recorded separately. Inventory items that are not findings skip this review and keep their recorded traces, so that the clean agent's time goes to the findings.